Base44, according to its listing in the claude.com marketplace, is "an AI-powered app builder that turns ideas into production-ready apps, faster." That description is the listing's own claim about the product. It appears in the entry for the Base44 connector, the integration that lets people create, edit and manage Base44 apps from within Claude, and it follows an invitation to make Base44 "a native part of your AI workflow".